**Another install of an existing MCP tunnel: keep the routes the same**

Another install is a further deployment of the tunnel stack for a Claude Enterprise MCP tunnel that already exists. It must use the same routes as the existing install. On Docker Compose, that covers the `routes` entries in `config/mcp-proxy.yaml` and the names under `servers` in `config/tunnel-client.yaml`. The new install also uses the same tunnel ID and tunnel domain in its `.env` file.